A teammate has handed Tomasz a secret string for the hospitality group's Microsoft Foundry setup. His older script for Google Cloud put a token after the word "Bearer", and he wonders whether this secret belongs in the same spot.

Anthropic's curl example for the Claude Messages API on Microsoft Foundry does something else: it authenticates with a header named `api-key`, whose value is the Foundry API key.

```bash
-H "api-key: $ANTHROPIC_FOUNDRY_API_KEY"
```

Tomasz stores the key in the environment variable `ANTHROPIC_FOUNDRY_API_KEY` and adds that line to his request to `https://$ANTHROPIC_FOUNDRY_RESOURCE.services.ai.azure.com/anthropic/v1/messages`. The header is wrapped in double quotes so that the shell fills in the variable. The `Authorization: Bearer` header from his old script is what the Google Cloud examples use; the Foundry example doesn't include it.